**Does re-serializing my JSON break a fallback credit match?**

*Our queue stores refused Claude requests and rebuilds them with sorted keys. I also trim history on retries to save tokens. Is either one risky?*

Sorting is safe and trimming isn't. For fallback credit redemption (beta), the API compares parsed requests, so whitespace and key order have no effect. The values are what count. These fields must match the refused request: `system`, `messages`, `tools`, `tool_choice`, `thinking`, `cache_control`, `output_config`, `mcp_servers`, `context_management` and `container`. A few narrow exceptions cover `thinking`, effort and task budget.

Trimming history changes `messages`, and a differing message produces the reason `body_mismatch`. Leave `thinking`, `redacted_thinking` and `connector_text` blocks from earlier turns where they are, even though the model changes, because the API handles them.